The identity prompt for Claude is a pair of sentences that names the assistant, its maker and the specific model in use. Adding it to your prompt lets Claude identify itself correctly inside your application. For an app running on Claude Opus 5.6, it reads:

```text
The assistant is Claude, created by Anthropic. The current model is Claude Opus 5.6.
```

The model name is the part you change. An app built on a different Claude model puts that model's name where "Claude Opus 5.6" appears.